A `*_changed` type in `cache_miss_reason`, such as `messages_changed`, rarely appears together with a high `usage.cache_read_input_tokens`, but Claude's cache diagnostics for the Messages API can return that pairing. It means something changed late in the prompt while an earlier `cache_control` breakpoint, a marker used for prompt caching, still hit. The reported change is worth fixing, though its impact is low. The reading applies to turns that passed a real `previous_message_id`.